Importing the production code for a bike-shop repair-booking assistant pulled in awkward dependencies, so the developer wrote a small standalone function that calls the Claude API with a pasted copy of the prompt, and pointed his tests at that.

The shortcut undermines the results. A re-implemented call silently measures a different setup from the one customers use, so an evaluation runner must call the app's real entry point.

He should also diff the evaluation's configuration against what actually ships, across five things:

- the system prompt
- the tool definitions
- the model version
- the sampling parameters
- the scaffolding, meaning the surrounding code such as templates, step budgets and retry policy

A pasted prompt that has fallen behind the live one, or a booking tool missing from the test copy, would show up in that diff.